**Q: Can I lock a laptop so Claude Code only talks to the API providers we've approved?**

Yes. The `allowedProviders` setting limits which API providers a machine may use with Claude Code. An API provider is the route by which Claude Code connects to Claude, such as Claude for Teams or Enterprise, Claude Console, Amazon Bedrock, Google Cloud's Agent Platform, or Microsoft Foundry.

Two conditions apply. Set the key in endpoint-managed settings, and make sure the machine runs Claude Code v2.1.285 or later, which the setting requires. To keep older versions from running, the managed setting `requiredMinimumVersion` makes Claude Code refuse to start when the running version falls outside your approved range.